Legacy workspace keys on Claude Platform act as no one, and they continue to work after the people who set them up are gone. That persistence is the reason to replace them. Moving to another credential gives better security and better observability. Personal keys and service account keys differ on exactly this point: each is tied to an identity, so it does not outlive the person or service account that owns it.